A museum's exhibitions coordinator has agreed to let Claude build an add-on for planning loan requests. Before blocking out an afternoon, he wants to know what steps the conversation will go through and when he will get something he can install.

In Claude Cowork, the create-cowork-plugin skill from Anthropic's knowledge-work-plugins repository lays out a five-phase workflow:

1. **Discovery**: understand what the user wants to build.
2. **Component Planning**: determine which component types are needed.
3. **Design & Clarifying Questions**: specify each component in detail.
4. **Implementation**: create all plugin files.
5. **Review & Package**: deliver the `.plugin` file.

Components are the parts a plugin can contain, such as skills, agents, hooks and MCP server integrations. For the coordinator, the first three phases settle what the loan-planning plugin should do and contain. The files are written in phase four, and the installable file arrives in phase five.